`skillScanningEnabled`, the setting for security scans in third-party (3P) deployments of Claude Desktop, gained wider coverage in v20.10192.0 (2026-12-29): the scans also covered plugins that people upload. Skills containing compiled Python or Node libraries could be saved from then on, with a caution. Most Office files and databases no longer brought a caution.